**Four questions to ask before a self-hosted session uses memory**

Is the host ready to give agents memory on your own infrastructure? Ask four things. Can the worker, the process that downloads stores and syncs changes, mount memory stores at all? Does it run on a POSIX filesystem? Can its user write to `/mnt/memory`? And if the worker is started by code you wrote, does that code forward the work item's secret to it? A yes to each question that applies meets the requirements for memory stores in Claude Managed Agents self-hosted sandboxes, a beta feature.